**Incident review: lost edits to a Managed Agents agent**

*Summary.* Two internal tools edit the same agent in Claude Managed Agents (beta, header `managed-agents-2026-04-01`). One afternoon the second tool dropped an edit and logged it as an unknown failure.

*What happened.* Tool A updated the agent. Tool B then sent its own update with the `version` it had read earlier, which was now stale. The API answered with HTTP 409 and `conflict_error`, the error type for a request that clashes with the current state of the resource. An agent update with a stale `version` is a typical cause.

*Why it was missed.* Tool B, written in Python, parsed the response correctly. The body follows the standard Anthropic API error format, with `type` set to `"error"`, an `error` object containing `type` and `message`, and a `request_id`. The tool then searched the human-readable text for a word that this message did not contain:

```python
# before
is_conflict = "stale" in body["error"]["message"]
# after
is_conflict = status == 409
```

The wording of `message` can change, so the status code is the signal for a conflict.

*A rejected fix.* One proposal sent 409s through the existing retry loop. That loop serves two other errors. On 429 `rate_limit_error` (too many requests), it takes its timing from the rate limit headers. On 529 `overloaded_error` (the service is temporarily overloaded), it retries with backoff. Resending the same stale `version` would conflict again.

*Action.* On 409, tool B now calls `client.beta.agents.retrieve` and shows the editor the current agent before a new update is sent.